**"@Claude what triggers do you have set up here?"**

Asking "@Claude what triggers do you have set up here?" in a Slack channel shows the standing work that Claude has set up there and lets you turn it off. The question can be asked in any channel where Claude Tag works. Claude Tag is the Slack integration in which Claude takes on tasks when tagged and can schedule its own follow-ups. It is in beta on Team and Enterprise plans.